**Questions and answers: Medium ratings, weights and open questions in Brand Voice**

*What does Medium confidence say about a guideline section?*
In the scoring methodology of Brand Voice, a Tribe AI plugin for Claude Cowork that generates brand guidelines, Medium means the section is reasonable, though more data or confirmation from the team could improve it. The rating needs at least 2 of five conditions. The section has 1-2 corroborating sources; it was inferred from patterns and not from explicit instruction; minor inconsistencies were settled by recency or authority; it is actionable but took some interpretation; or it may have one unresolved conflict.

*How much does a Medium rating count toward the overall score?*
It converts to 0.6, against 1.0 for High and 0.3 for Low. Overall confidence is the weighted average of the section scores.

*Which sections weigh most?*
Under the standard weights, Voice Attributes leads at 30%, followed by Messaging Framework at 25%, Tone Matrix at 20%, Terminology at 15% and Language Patterns at 10%. A Medium Messaging Framework therefore adds 0.15 (0.6 x 0.25), while a Medium Tone Matrix adds 0.12 (0.6 x 0.20).

*Can a Medium section produce an open question?*
Yes. Medium confidence with a minor inconsistency becomes a Low Priority open question. Low confidence sections rank higher: a gap makes the question Medium Priority, and a conflict makes it High Priority.

*What does an open question contain?*
Each one includes a recommendation that, if confirmed, would raise the confidence score of its section.